`rate_limits` is one of the two top-level fields of `SDKUsageReport`, the TypeScript Agent SDK's structured `/usage` report (experimental, exported in v0.3.273 and later). It contains the plan's usage rows in `limits` and the usage-credits spend in `extra_usage`. The whole field is `null` when Claude Code couldn't get the plan's usage. One cause is a session OAuth token that lacks the `user:profile` scope.

```typescript
function hasPlanUsage(report: SDKUsageReport): boolean {
  return report.rate_limits !== null;
}
```